**Q: The Python example I found says `AnthropicVertex`. I write Go and my colleague writes Ruby. What's the equivalent for Claude Models on Google Cloud (Google managed)?**

Go uses `vertex.WithGoogleAuth()` and Ruby uses `Anthropic::VertexClient`. `AnthropicVertex` is the base name of the Anthropic SDK client for Claude Models on Google Cloud (Google managed), and these languages name it differently:

- C#: `AnthropicVertexClient`
- Go: `vertex.WithGoogleAuth()`
- Java: `VertexBackend`
- PHP: `Anthropic\Vertex\Client`
- Ruby: `Anthropic::VertexClient`
- Rust: `vertex::Client`

If you attribute requests to end customers with user profiles, run the latest version of the client. It takes the profile's ID in its user profile argument and sends it as the `anthropic-user-profile-id` header.